**`client.beta.dreams`: create, retrieve and list (Anthropic TypeScript SDK)**

`client.beta.dreams` is the beta Dreams resource. Its `create` method sends POST /v1/dreams, and its `retrieve` method takes a dream ID and sends GET /v1/dreams/{dream_id}; each of the two returns a `BetaDream`. The `list` method sends GET /v1/dreams and has a different return type, `BetaDreamsPageCursor`. All three accept a request parameters object, shown here as `{ ...params }`.

```ts
client.beta.dreams.create({ ...params }) // -> BetaDream
client.beta.dreams.retrieve(dreamID, { ...params }) // -> BetaDream
client.beta.dreams.list({ ...params }) // -> BetaDreamsPageCursor
```